**Shared containers in Claude Tag self-hosted environments**

A shared container, one that serves more than one session in a self-hosted environment for Claude Tag (Claude in Slack), leaves data behind. Session transcripts remain, and so does Claude Tag memory, including memory from private channels and group DMs. A later session on the same container or disk can read those leftovers and change them. Anthropic strongly recommends one fresh container or VM per session to prevent this risk.